How many agents does it take to run a hundred sessions that share one configuration? In Claude Managed Agents the answer is one, because an agent persists after creation and sessions refer to it by ID. The PHP pattern has two parts: create the agent a single time and save the ID that comes back, then supply that saved ID whenever a session starts. The first part is `$client->beta->agents->create`, and the repeated part is `$client->beta->sessions->create`.

```php
// $storedAgentId was saved from $client->beta->agents->create()
$session = $client->beta->sessions->create(
    agent: $storedAgentId,
    environmentID: $environment->id,
    title: 'Quickstart session',
);
```